**Catching build errors before work stops in Claude Code**

Build errors are meant to be caught before committing or stopping work when a Claude Code plugin adds a Stop hook of type "prompt" with the matcher "*". The condition is use of the Write/Edit tools. In that case the prompt calls for confirming that a build such as npm run build or cargo build took place, and for blocking with a build request if it did not:

```
Check if code was modified. If Write/Edit tools were used, verify the project was built (npm run build, cargo build, etc). If not built, block and request build.
```

This is the Build Verification pattern in "Common Hook Patterns", a reference in Anthropic's plugin-dev plugin.